Reading through container output on his first test run, a support-tools developer spots what looks like a failure and wonders whether to rebuild. He is running `docker-memory/`, the self-hosted sandbox demo in anthropics/claude-quickstarts that gives Managed Agents sessions a memory store. The line in the container log is:

```
failed to download skill
```

The demos' runbook marks this as expected in the memory demo. The skills API takes the environment key, the credential that the host uses to poll for work. The `docker-memory/` variant never puts that key in a container. Each container authenticates with a per-session token instead, so that one session cannot reach another session's work or memories. Without the environment key inside the container, the skill download fails. The message follows from the design, and the runbook points to the README for more.